**Q: I disabled `cc-plugin-telemetry` in `/plugin`. That means Claude Code's analytics are fully off now, correct?**

Not quite. `cc-plugin-telemetry` is a built-in mod, one of the plugins that ship as part of Claude Code, and its job is to send the analytics records that some mods log, such as built-in ones. It's on wherever Claude Code's own analytics are on. Disabling it in `/plugin` stops that mod but leaves Claude Code's own analytics running.

To stop both the mod and those analytics, set `DISABLE_TELEMETRY`. Don't count on `disableAllHooks`, `--bare`, or `--safe-mode` for this, because the settings and flags that stop installed mods have no effect on built-in ones.